Diego, a freelance developer, moves between devices all day. He codes with Claude Code in the morning, checks on things from the Claude mobile app on the train, and uses Claude in a browser at a client's office. He wants Claude to reach his GitHub account in each of these places and dreads configuring it three times.

A remote connector, which connects Claude to a tool through the web, solves this. Remote connectors work across all Claude surfaces: web, mobile, Cowork, Claude Desktop and Claude Code. Once Diego connects one, it is available everywhere without extra setup, so a single connection covers the terminal, the phone and the browser. He adds it from the connectors page or the Connectors Directory.

A desktop extension would not meet his goal, since desktop extensions are unavailable on web and mobile.